`mcp__claude_ai_Apollo_MCP__apollo_email_accounts_index` lists the email accounts linked in Apollo.io, and the Apollo plugin's `sequence-load` skill calls it in its third step, before searching for leads to add to an outreach sequence. If the tool returns one account, the skill uses that account automatically. If it returns multiple accounts, the skill has Claude show them and ask the user which one to send from.